**Worked example: an advisor passes over the save request**

An advisor runs the portfolio-rebalance-review skill from Anthropic's Claude for Financial Advisors plugin for the Harringtons. Nothing is saved for them in the analytics platform, and the risk and stress analytics need a saved portfolio. Claude sends one message with a question about a position that wouldn't resolve and, last, a request to save the holdings. The advisor replies, "Exclude that position," and says nothing about the save.

The skill handles this reply exactly like a no, because asking again would be a second request. Nothing is saved and the analytics don't run. Claude continues with the work that needs no saved portfolio: the drift analysis, the model reads and mapping, the plan and the memo. Step 4b, which saves a proposed book, isn't offered, and the further reads aren't either.

The written file carries no trace of the omission. No figure is marked pending, no gap line appears, nothing is computed as a substitute, and the Data Note, Executive Summary and memo don't mention the analytics. The skill's reasoning is that such a line would tell a reader something is still owed when nothing is. The single explanation is one line in chat in Step 6's close, which tells the advisor the analytics run only on a saved portfolio and what a yes would do.

Claude does not raise the save again in that conversation. Suppose the advisor then writes, "Actually, run the stress tests." Because the close has already explained what they need, that request is agreement. Claude saves the portfolio, runs the analytics and folds them into the file already written. A late yes, or a request for the comparison, would count the same way.